**Is there a Claude plugin that helps with putting paid tiers and usage caps into my app?**

Yes, there is one called Pmitz in the Claude Marketplace. The plugin adds three things to an application: subscription plans, feature access and usage limits. It does this work with Pmitz itself, so the plans and limits that end up in your application are built on Pmitz. You have a choice of where to work with it, since the plugin supports use either on your own server or in a sandbox.